Long conversations drain a Claude for Government allowance faster, because Claude rereads the conversation each time the user sends a message. After a break, the first message in a long conversation can use much more. Finishing long work in one sitting helps the allowance last, and so does starting a new conversation when the earlier messages are not needed or the work is unrelated. A user who reviewed a contract in the morning and needs a meeting agenda in the afternoon should start fresh.